**Q: I use Claude through the Google managed offering on Google Cloud. I appended `/v1/messages/count_tokens` to my URL as I would on the Claude API. Is that the right path?**

No, the Google managed route has its own address. Claude's Token Count API, in the beta Messages API, counts the tokens in a Message, including tools, images and documents, without creating that Message. Its standard path is `POST /v1/messages/count_tokens`, but on Google Cloud (Google managed) the request goes to this URL:

```
https://aiplatform.googleapis.com/v1/projects/$ANTHROPIC_VERTEX_PROJECT_ID/locations/global/publishers/anthropic/models/count-tokens:rawPredict
```

The host is `aiplatform.googleapis.com`, your project ID comes from the `$ANTHROPIC_VERTEX_PROJECT_ID` environment variable, and the path ends in `count-tokens:rawPredict`. No `/v1/messages/count_tokens` segment appears anywhere in it.